A tech lead planning captions for a webinar product is writing tickets for her team. She wants a checklist of everything the browser app has to listen for, from incoming text to actions taken by the host.

The Zoom plugin's live transcription guide, in Anthropic's knowledge-work-plugins repository, names five key transcription events in the Zoom Video SDK for Web:

- `caption-message`: transcription text is received.
- `caption-status`: status changes.
- `caption-enable`: captions are enabled or disabled.
- `caption-language-lock`: the language is locked by the host.
- `caption-host-disable`: the host disabled captions.

An app subscribes with `client.on`, passing the event name and a handler function. The guide's React component registers its handlers this way and removes them with `client.off` during cleanup:

```javascript
client.on('caption-message', handleCaption);
client.off('caption-message', handleCaption);
```